**What happens to the security-guidance plugin's reviews if its SDK install fails or Python is too old?**

*We run Claude Code on some machines with no network access for `pip`, and a few are on Python 3.9. Some developers go through Bedrock.*

The outcome depends on how Claude Code authenticates. The security-guidance plugin installs the Claude Agent SDK on first run. When that install fails, or when the available Python is older than 3.10:

- **First-party authentication:** the commit review still runs, but as a single-shot review in place of the agentic one.
- **Third-party providers such as Amazon Bedrock or Google Cloud's Agent Platform:** the model-backed reviews need the SDK themselves, so they skip.

Your Bedrock developers on affected machines lose the model-backed reviews. If an older Python is the cause, the plugin displays a one-time notice.